**Design note: who should review security posture in Claude Enterprise**

*Context.* A Claude Enterprise organization wants its IT reviewers to see the security center, the page reached through "Security posture" in Organization settings. It shows how the organization's Claude settings compare with Anthropic's recommended configuration.

*Access paths.* There are two. The Primary Owner and Owners can open the security center. Anyone else needs a custom role that includes Security posture access, granted through role-based access control (RBAC).

*Constraints on the custom role path.* A custom role applies only to members whose role type is Custom, so a reviewer with another role type gains nothing from it. The path is also not open everywhere: some organizations, including HIPAA-ready ones, can't give Security posture access through custom roles. In such an organization, Owners and the Primary Owner can still open the page.

*What reviewers can see.* Besides the controls (the settings under review), the page displays adoption and activity figures on how members use Claude. It also lists what each custom role allows across connectors and Claude features, which makes it useful for reviewing the roles themselves.

*What the page won't do.* The security center doesn't change settings, because it is view-only. When a reviewer finds something to fix, the change is made on that setting's own page in Organization settings.

*Decision.* Where the organization allows it, give IT reviewers a custom role with Security posture access and check that their role type is Custom. Otherwise, have an Owner open the page.